An older TypeScript service that writes weather bulletins for sailors builds its requests to Claude by hand and does not use Anthropic's client library. Its maintainer records each bulletin run as a traced step, yet the API-side records never link up with it.

For raw HTTP or another client, Claude API spans (timed records of operations) are connected to an application's OpenTelemetry traces by injecting the active span's trace context into the request headers. With no Anthropic SDK in the path, the service does this itself, using `@opentelemetry/core` and `@opentelemetry/api`.

```typescript
import { context, defaultTextMapSetter } from "@opentelemetry/api";
import { W3CTraceContextPropagator } from "@opentelemetry/core";

new W3CTraceContextPropagator().inject(context.active(), headers, defaultTextMapSetter);
```

Here `headers` is the object holding the outgoing request's headers. Since `context.active()` supplies the active span's context, the line runs inside the bulletin step's span, before the request is sent to the Claude API.